Anthropic's Zero Trust for AI agents guide treats the security of an organization's own deployed agents as only half of the job. The remaining half, it argues, is running security operations quickly enough to contend with attackers who are themselves accelerated by AI. The guide warns that response processes measured in days are too slow when exploits appear within hours of a patch. It adds that agentic adversaries might attack hundreds or thousands of systems in the time a human needs to review a single alert.